Amara is writing a thin HTTP wrapper that lets her research lab halt agent jobs running on its own cluster. She has the URL and the body worked out and now must decide which request headers the wrapper should expose.

The Claude API's beta Stop Work endpoint, `POST /v1/environments/{environment_id}/work/{work_id}/stop`, stops a unit of work in a self-hosted environment and accepts three optional headers. `anthropic-version` is a string, `anthropic-beta` is an array of beta values, and `anthropic-workspace-id` is a string. The reference examples send these values for the first two:

```
anthropic-version: 2026-10-21
anthropic-beta: managed-agents-2026-04-01
```

Amara makes those two values her wrapper's defaults and leaves `anthropic-workspace-id` as an optional setting. Of the reference examples, the one for Claude Platform on AWS is the one that sends it.